**Scope of the client-side fallback middleware**

The client-side fallback middleware retries refused Claude API requests on another model, and it handles only calls to the beta Messages methods. A call made through any other method passes outside it. More broadly, a request that is sent without fallback gets no fallback retry, and its refusal (`stop_reason` set to `refusal`) returns to the application. Retry handlers, background workers, and subagents are code paths that can send a request this way.